An engineering manager, Mei-Ling, notices token charges for security scanning that nobody remembers starting. The project in question covers a retired marketing site that once had scheduled scans, and she would like the activity to stop.

The cause is the move from the earlier version of Claude Security (beta, Claude Enterprise plans), which was retired on November 23, 2026. A project that had a scan schedule on normally started continuous monitoring by itself within a day or two after it moved. In continuous monitoring, Claude reviews all the project's code and keeps reviewing it, charged at token cost.

To stop it, the owner or anyone with the Full role clicks "Pause scans" in the project's menu. Mei-Ling should check her other scheduled projects as well, because some arrived paused instead, for example when another project already covers the same code.